Which files exist for each modernization stage, and when were they last changed? In the Code Modernization plugin, that question is answered by a table with a row for every stage, built from the contents of `analysis/$system/` and `modernized/$system*/`, where `$system` is the system being modernized. The table is the inventory step, the first of four in the `modernize-status` command. A staleness check follows it, then a secrets hygiene check, and the command closes with its final verdict.